**I connected my personal Microsoft account and asked Claude to set an automatic reply and search a team site. Neither worked. I thought the connector covered all of Microsoft 365?**

A personal account covers Outlook and OneDrive, and both of your requests fall outside it. With a personal Microsoft account (Free, Pro, Max, and Ultra plans), Claude's Microsoft 365 connector doesn't include:

- SharePoint or Teams
- meeting summaries
- inbox rules or automatic replies
- shared mailboxes or shared calendars
- finding times when other people are free

Shared drives and team sites aren't searched either. For files, Claude looks in your own OneDrive, which includes shared items you've added to it. SharePoint and Teams need a work or school account.